Three properties of a Claude API external key config can be sent in an update: its human-friendly name, its data residency geo, and its KMS provider identity with auth coordinates. None is required, and all accept null. They map to the body parameters `display_name`, `geo` and `provider_config` of the beta Update External Key endpoint, `POST /v1/organizations/external_keys/{external_key_id}`. The last two lock when any workspace references the config.